Get Chat Project Usage and List User Activity (filtered by `project_id`) were both covered by a Claude Enterprise Analytics API fix scheduled for November 24, 2026. It was to count most project chat messages that had been left out, such as those sent after a chat moves into a Cowork cloud session. The first endpoint could then show more projects and higher `message_count`, `distinct_conversation_count`, and `distinct_user_count`. The second could show more users, higher `message_count` and `distinct_conversation_count`, and a later `last_activity_date`. Data from November 20, 2026 (UTC) onward was affected, with no recount before that.